**Q: I built a custom role to restrict Claude Cowork and assigned it to a group, but some members seem unaffected. What did I miss?**

Check each member's own role. Custom roles apply only to users whose role is set to Custom. Someone who is still on a built-in role isn't governed by the custom role, even as a member of the group it was assigned to.

Your overall approach is the right one. RBAC (role-based access control) determines who can access Claude Cowork, Claude Code, and other product surfaces, and it works through custom roles assigned to groups. Set the unaffected members' role to Custom so that the group's custom role applies to them.